**Connector tools that appear disabled in Claude Code**

When a Claude Enterprise member with the "Custom" role finds a tool from an organization-added connector shown as disabled in Claude Code, the tool may be blocked for them. Claude Code rejects blocked tools, since enforcement happens on Anthropic's servers and reaches every surface routing connector traffic through Anthropic. The role-level control is on the Connectors tab of the role editor, where an organization sets custom-role connector permissions.